**Q: Someone sent me an RFP, my first ever. If I hand it to the proposal-builder skill in Anthropic's Small Business plugin, what should happen first?**

A go/no-go check, meaning a decision on whether to bid at all. The skill's gotchas file tells Claude to check the mandatory qualifications in the RFP (request for proposal), such as an insurance requirement, before drafting anything. A full response is an evening of work, and that evening is wasted if you are disqualified. The file's example concerns umbrella insurance:

```
Go/no-go: requires a USD 2M umbrella, you carry USD 1M. Disqualifying unless you
can bind more before the 8th. Worth checking before I write the rest?
```

The failure it describes is writing the whole response and mentioning the insurance requirement at the end.